### A failing assertion on thread costs

*My test asserts that the sum of every thread's `list_cost` equals the session's `list_cost` in Claude Managed Agents. It fails. Should I add a small tolerance for rounding?*

Drop the assertion, because rounding is only one of two causes. Every figure is rounded independently, which produces small gaps, but the session figure also includes session running time on top of what the threads report. A rounding tolerance doesn't account for that second part. Each thread's own `usage`, with its per-thread `list_cost` and `active_seconds`, is useful for seeing how threads compare. For the total, the session figure is authoritative: read it from the `session.usage` event or from the session object's `usage` field.